Before approving a backup-model plan, the founder of a wedding-speech writer wants a cost estimate. Her developer proposes passing declined drafts from Claude Opus 5.5 to Claude Opus 4.8 from inside the Python SDK.

That plan is client-side fallback, beta SDK middleware for the Messages API. Every retry it makes is a separate request, charged at the prices of the fallback model that receives it. A draft handed to `claude-opus-4-8` is billed at that model's prices. With a longer list, each further retry is another request. In some cases the refusal is billed as well, so the estimate should allow for it.

One item keeps the total down: the middleware redeems fallback credit automatically, so a cached conversation isn't billed as a second cache write. Where server-side fallback is available, it is the preferred option, because it needs one request instead of two.